The head of knowledge management at a firm finds that a general assistant knows nothing of the firm's matters or its house methods, and she asks what can be changed. Anthropic's guide to Claude for the legal industry describes three building blocks that make Claude specific to a legal organization. Connectors give Claude access to the firm's matter data. Skills teach it how to complete specific legal tasks in a repeatable way. Plugins bundle skills, subagents (narrowly scoped helper agents) and connectors into installable packages for a specific practice area. Her two complaints therefore have separate fixes: a connector addresses the missing matter data, and a skill addresses the missing method. A plugin delivers both to one practice group as a single package.